With an agent and an environment already in hand, the next thing a Claude Managed Agents application needs is a session ID, since sending messages and streaming events both require one. A session cannot start without an existing agent, which it references by ID, or by ID and version in a hash of type `"agent"`. The Ruby SDK call that produces the session is `client.beta.sessions.create`, and `session.id` holds the identifier afterward.

```ruby
session = client.beta.sessions.create(
  agent: {type: "agent", id: agent.id, version: agent.version},
  environment_id: environment.id,
  async_tools: {type: "enabled"},
  title: "Quickstart session"
)
session_id = session.id
```